On his first week with infrastructure code, a junior developer is asked to attach a certificate authority's certificate to a tunnel and wants the shortest list of inputs. The `anthropic_beta_tunnel_certificate` resource in the Anthropic Terraform provider has two required String arguments, `ca_certificate_pem` and `tunnel_id`, and one optional argument, `betas`.

A typical configuration takes `tunnel_id` from the `id` of an `anthropic_beta_tunnel` resource and passes the PEM-encoded CA certificate in through a variable:

```terraform
variable "tunnel_ca_pem" {
  type        = string
  description = "PEM of the CA certificate that your gateway's server certificate chains to."
}

resource "anthropic_beta_tunnel_certificate" "example_beta_tunnel_certificate" {
  tunnel_id          = anthropic_beta_tunnel.example_beta_tunnel.id
  ca_certificate_pem = var.tunnel_ca_pem
}
```

He can leave `betas` out, since it only lists extra values for the `anthropic-beta` header.